**Worked example: the events of one successful workflow run in Claude Managed Agents**

In Claude Managed Agents (beta, header `managed-agents-2026-04-01`), a workflow is a program that an agent writes to run many agents and combine their results. A workflow run is one execution of that program. Suppose you ask a contract-review agent which of 300 contracts have a change-of-control clause, and it starts a run.

The first event on the session's stream announces the run and lists its phases:

```json
{
  "type": "workflow_run.created",
  "id": "sevt_01abc...",
  "workflow_run_id": "wrun_01J8XkN5uT3vHpLqRfWdY2",
  "name": "Find change-of-control clauses",
  "description": "Reads each contract and lists those that have the clause.",
  "phases": [
    {
      "id": "wrph_01Kd3a1f3",
      "name": "Read the contracts",
      "description": "Reads each contract for the clause."
    },
    { "id": "wrph_01Kd3b7c9", "name": "Reconcile the findings", "description": null }
  ],
  "processed_at": "2026-10-09T14:01:45Z"
}
```

`workflow_run.status_running` follows. Phase events then mark each phase, and every thread that the run creates sends a `session.thread_created` event with the run's `workflow_run_id`. A phase event identifies its phase by ID only:

```json
{
  "type": "workflow_run.phase_started",
  "id": "sevt_01def...",
  "workflow_run_id": "wrun_01J8XkN5uT3vHpLqRfWdY2",
  "workflow_run_phase_id": "wrph_01Kd3a1f3",
  "processed_at": "2026-10-09T14:01:46Z"
}
```

Here `wrph_01Kd3a1f3` matches the `id` of "Read the contracts" in the `phases` list. That match is what you normally see, but the API doesn't guarantee that a `workflow_run_phase_id` appears in `phases`.

The run's last event says how it ended:

```json
{
  "type": "workflow_run.status_ended",
  "id": "sevt_01ghi...",
  "workflow_run_id": "wrun_01J8XkN5uT3vHpLqRfWdY2",
  "result": { "type": "completed" },
  "processed_at": "2026-10-09T14:09:12Z"
}
```

The session still has one step left. The agent answers, "41 of the 300 contracts have one," and then `session.status_idle` arrives with the stop reason `end_turn`.